**Can I post a "looking good so far" score while my hill-climb round is still finishing? And what should the final post look like?**

Hold the score until every case has landed. In an eval hill-climb on a Claude-powered app, a partial read can show a gain or loss whose sign flips when the batch finishes. If you can't avoid giving a mid-run figure, flag it as `N/total` (cases completed out of all cases) so that nobody takes it as final.

Once the round is complete, the chat update leads with a one-line headline giving the variant, the movement in test score and the change:

```text
v3 test 0.71 -> 0.74, change: <one line>
```

Follow it with a pointer to `report.html#tab=summary` (full viewer) or the pasted status table (lite report).